The pre-sync check for Claude Tag, the product that runs Claude in Slack, looks for three risky changes before a repository's settings go out through the Claude Tag API (beta, Claude Enterprise only):

- **A changed guest policy.** This setting decides what Claude does while a Slack guest is present, and changing it can end running sessions.
- **A cleared stored `false`.** The setting goes back to its inherited value, which can turn Claude on.
- **A cleared `restrict` guest policy.** Claude may then be able to answer while a Slack guest is in the channel.